An interrupted design session should still leave a usable binder panel, so Claude is asked to produce complete first versions of `designs.csv`, `models/` and `report.md` early on. The CSV has a row for every design, and `models/` has a file for each. The full set of outputs adds `dossier.md` with its own per-design CSV, plus the `jobs/` folder for scripts and logs. Candidates are to be grouped in batches, letting a tool run load its model a single time. All of this is specified in the design brief for Anthropic's Binder Gauntlet skill.